A sales representative deleted last quarter's chats about a client he no longer handles, yet Claude still brings that client up in new conversations. He is a member of a Claude Team plan organization.

In Team and Enterprise organizations, memory entries are the pieces of context that Claude saves from chats, and they are stored with encryption at rest. Deleting a conversation doesn't remove the entries generated from it, and the same holds when the conversation is deleted under a retention period. Members can delete individual memories while memory is on. He opens Settings > Your Claude, selects "Manage" next to Your memory (or goes to Settings > Memory in the older layout), finds the client under Topics and selects "Delete". If an owner has turned memory off for the organization, he can't delete entries in Settings until it is back on.